**Q: I just found the legal-builder-hub plugin. What does its `cold-start-interview` skill actually do?**

It interviews you about your practice and gets you set up with a first batch of skills. The skill belongs to the legal-builder-hub plugin in Anthropic's GitHub repository anthropics/claude-for-legal. It asks what kind of lawyer you are, builds a practice profile from your answers, and then recommends and installs a starter pack of community legal skills. Its own description says "This IS the cold start for the whole ecosystem," meaning it is the skill that tells a new user what to install first. You start it with this command:

```
/legal-builder-hub:cold-start-interview
```